**Q: Anything that bites when I restart a Claude message thread from the helper's params?**

Two things. The params are the fields and full conversation held by the SDK's message thread helper (beta header `message-threads-2026-08-12`). You read them as `thread.params`, or `thread.Params` in C# and Go, `thread.params()` in Java, and `$thread->params()` in PHP.

First, a thread built from them sends each message exactly as you gave it, including its `cache_control` prompt caching breakpoints. Breakpoints from many turns can add up, and you must stay within the limit of 4. Going over returns a 400 error with the code `thread_unsupported_request`.

Second, the params omit the request options in every SDK but Ruby, so supply those again when you create the new helper.